Mei, a technical writer who maintains a docs site through her employer's gateway, pressed Enter at a Claude Code message about classifier charges and expected the interruptions to end. Claude Code keeps asking her to approve actions and has now offered to switch her to a different mode.

Two separate things are happening in auto mode, where a classifier checks actions before they run. Pressing **Enter** acknowledges the classifier charge notice, but it doesn't stop the approval prompts. Those appear when server-side checks aren't reaching the session and the API has stopped accepting Claude Code's fallback classifier requests.

The offer needs care: if Claude Code proposes accept edits mode, that mode has no safety check. To stop the prompts while keeping auto mode on v2.1.337 or later, Mei's first step is getting the gateway to pass the server's checks through.